Knowing the price of a token leaves an organization with only part of the picture of its Claude Code spending on Google Cloud. Anthropic made that point in "Manage costs and demonstrate ROI for Claude Code on Google Cloud" and directed attention to a figure that usage tracking lets teams monitor and analyze. The measure it ranked as most important is cost per task.